**What drives reasoning under adaptive thinking**

Under adaptive thinking, the Claude API mode set with `thinking: {type: "adaptive"}` on Claude 4.6 and later models and Claude Mythos Preview, reasoning grows with two inputs: the effort level and the complexity of the query. An easier query may be answered directly. The frequency of those direct answers is not uniform across models. Claude Fable 5.2 and Claude Mythos 5.2 illustrate one end of the range, thinking before almost every reply at `high` effort and above.